One set of instructions, several underlying models: the results can differ, because packaged instructions add to a model and depend on it for their effect. A developer planning to deploy on both Claude Sonnet and Claude Haiku should therefore try real usage on both and write wording that serves each well. This is the Agent Skills practice of testing with all the models you plan to use, part of what makes a Skill good alongside being concise and well-structured.